`wait_for_message` is implemented in the Claude Cookbook's async multi-agent orchestration recipe as a timed wait on the agent's `asyncio.Event` in the shared hub. The Python handler sets the agent's status to "idling", waits up to 60 seconds, and then restores the status to "active". The tool result is "woke: new messages" when the event is set, or "woke: 60s timeout" when time runs out.

```python
hub.status[name] = "idling"
try:
    await asyncio.wait_for(hub.event[name].wait(), timeout=60)
    out = "woke: new messages"
except TimeoutError:
    out = "woke: 60s timeout"
hub.status[name] = "active"
```